**Picker, confirm dialog and progress bar compared**

The widget-templates reference of the `build-mcp-app` skill, in the `mcp-server-dev` plugin of anthropics/claude-plugins-official, offers copy-and-fill HTML scaffolds for common MCP app widgets. Three of them are the single-select picker, the confirm dialog and the long-running progress bar. All three receive data through the `app.ontoolresult` handler and parse JSON from the text content, but they expect different shapes and respond differently.

| | Picker | Confirm dialog | Progress |
|---|---|---|---|
| Data read | `{ items: [{ id, label, sub? }] }` | `{ message, confirmLabel? }` | `progress`, `total`, optional `message`, `done` |
| What appears | A clickable list | A message with Cancel and Confirm buttons | A label and a bar |
| Message sent | `Selected: ${it.id}` | "Confirmed." or "Cancelled." | None in the template |

The picker and the confirm dialog both gather a decision from the user. In the picker, every entry in `items` becomes a list row, and clicking a row sends its `id` back as a user message. In the confirm dialog, the tool's `message` fills the prompt text, and `confirmLabel`, when present, replaces the word on the Confirm button.

The progress widget displays state. Its handler fires when the job completes, and intermediate updates arrive through that same handler if the server streams them. The bar's width is `progress / total` expressed as a percentage, and the label shows `message` or, failing that, the two numbers as `${state.progress}/${state.total}`. Once `done` is set, the label reads "Complete" and the bar fills to 100%.